The founder of a five-person startup doubts that her team can produce enough reactions to improve its coding assistant. She has one veteran engineer who writes long, specific comments and a handful of thumbs from everyone else.

The Warp team's position, published on claude.com on August 26, 2026, is that feedback quality matters more than volume, though volume helps. A small amount of detailed, domain-specific feedback from a senior engineer can be worth more than lots of cursory feedback, because a binary thumbs up or down doesn't say why. Warp founder Zach Lloyd says really good signal can come "even from a relatively small sample size if it's very detailed feedback from a person around domain specific knowledge that the agent otherwise would have no way of getting." He adds: "That said, the bigger the corpus of quality signal, the better."